**Invite link (Claude Team and Enterprise plans)**

An invite link is a shareable link that lets teammates join a Claude organization directly, so nobody has to send each person an individual email invitation. It is a feature of Team and Enterprise plans, although SSO organizations do not have it. Four operations are possible on the link: generating, copying, disabling and regenerating it. All four are open to people with the Admin role and above.